**Correcting a draft announcement about CMEK for Claude**

An administrator at an eligible organization on a Claude Enterprise plan drafts a note about customer-managed encryption keys (CMEK). CMEK lets such organizations, and eligible ones on the Claude Platform, have Anthropic encrypt certain Claude data with a key they provision themselves. A colleague reviews four sentences in the draft.

**Draft:** "CMEK is required if we want our data encrypted."
**Correction:** Anthropic already provides encryption by default. CMEK is an optional feature that we can enable in place of that default.

**Draft:** "Our key will encrypt everything in Claude."
**Correction:** The key encrypts certain data, with our team's chats, projects, and files as examples. For the full account of what is encrypted, point readers to the "Customer-managed encryption keys" page in the Claude API Docs.

**Draft:** "We won't be able to see when Anthropic uses the key."
**Correction:** We will. Every operation Anthropic performs with our key gets recorded in our own cloud provider's audit logs.

**Draft:** "Nothing else about Claude changes."
**Correction:** CMEK disables or changes some things in Claude and carries limitations. The same Claude API Docs page spells these out, and it also holds the setup guides for each cloud provider.

**Revised note:** "We have the option of replacing Anthropic's default encryption with our own key for data such as chats, projects, and files. Anthropic's use of the key will show up in our cloud provider's audit logs. Some things in Claude will be disabled or changed, so we are reviewing the limitations before enabling it."